# Planning Note: Adding the Benevity Connector to a Claude Team Organization

**Purpose.** Our workplace giving committee needs a list of education nonprofits to consider. We propose using the Benevity connector, an integration that lets Claude search Benevity's nonprofit database, in our Claude Team organization.

**Cost.** No new budget line is needed. The integration carries no extra charge on any paid Claude plan, Team included, and nobody has to open a separate Benevity account.

**Who sets it up.** On Team and Enterprise plans, the organization-level setup belongs to an organization owner. Our owner will navigate to **Admin settings > Connectors**, select **Browse connectors**, find and select **Benevity**, and then select **Add to your team**.

**How the committee will use it.** Corporate giving research is one of the connector's example uses. Our opening prompt will be:

```
Find verified nonprofits focused on STEM education for workplace giving programs
```

The prompt states the cause (STEM education) and the purpose (workplace giving), and it asks for verified organizations.

**Currency of the data.** A committee member asked how current the results would be. Claude accesses Benevity's database in real time through the connector, and Benevity's organization profiles are updated on a regular basis.

**Limit to record.** The connector is a research tool. Donations cannot be made through Claude, so any gift is made by visiting the chosen nonprofit's website directly.